Tomás maintains a shared HTTP wrapper that his team uses for all calls to the Claude API. It sets the API key and the version header and nothing else. A colleague wants to use it to look up MCP tunnels and asks whether the wrapper is ready as it stands.

It is missing one header. The Claude API's Tunnels API is in research preview, and requests to it, including Get Tunnel (`GET /v1/tunnels/{tunnel_id}`, which fetches a tunnel by ID), require the beta header `anthropic-beta: mcp-tunnels-2026-06-22`. Tomás extends the wrapper so that tunnel requests go out like this:

```bash
curl https://api.anthropic.com/v1/tunnels/$TUNNEL_ID \
    -H 'anthropic-version: 2026-10-21' \
    -H 'anthropic-beta: mcp-tunnels-2026-06-22' \
    -H "Authorization: Bearer $ANTHROPIC_API_KEY"
```

He keeps the header value in one constant and notes beside it that the Tunnels API may change without a deprecation period.